**After `thread_not_found`, can I just flip `"continue"` to `"create"` and resend the same small request?**

That would start a thread holding only your newest messages. Replaying a Claude message thread (Messages API beta) means sending the whole conversation from your own copy, with `system` and `tools` restored, in a new request containing:

```json
"thread": {"type": "create"}
```

Then continue from the `id` of that response. Watch the first continue request after the replay. If it returns `thread_not_found` again, the API may be unable to store this conversation, as can happen with a very large one. In that case, stop replaying and send the conversation without the `thread` field.